`setup.extraEnv` and `tunnel.client.extraEnv` are the Helm values that pass a forward proxy's address to the setup component and the tunnel client of a Claude Enterprise MCP tunnel. Each gets the same `HTTPS_PROXY` entry. When you merge them into `values.yaml`, reuse keys that are already present, such as `tunnel`.

```yaml
setup:
  extraEnv:
    - {name: HTTPS_PROXY, value: "http://proxy.example.corp:3128"}
tunnel:
  client:
    extraEnv:
      - {name: HTTPS_PROXY, value: "http://proxy.example.corp:3128"}
```